**What triggers the "leave the wait tool available" error**

`must leave the wait tool available after its last message` identifies a 400 error in the Claude Messages API that follows a mid-conversation tool change. Either a `tool_removal` block withdrew the wait tool, or a `tool_addition` block defined a custom tool named `wait` that replaced it. The underlying rule is that the wait tool stays available after the last message whenever `messages` contain a running or late result. The end of every async call doesn't lift the rule.